A marketing analyst on a new Windows laptop reports that Claude Desktop on 3P can't get anything done. Each step stops with `blocking because Git Bash wasn't found`. Their administrator, Paul, plans to add one line to the company's check and move on.

The check is a hook, which runs at a set point in a session. On Windows without Git for Windows, a `PreToolUse` or `PermissionRequest` hook written for Bash can block every tool call that it matches. Adding only `"shell": "powershell"` or only `"onFailure": "continue"` doesn't fix it: the tool calls can stay blocked, or they go ahead without the hook's check.

Whether the hook comes from a plugin or from Claude Code managed settings, Paul makes one of three real changes. He installs Git for Windows, rewrites the hook in exec form to run without a shell, or sets it up fully as a PowerShell hook.